Moving a workspace off your own bucket without writing code involves up to two settings and a save. For Sealed Safety Data, pick a different bucket under **Sealed Safety Data storage** (talk to the Anthropic account team before doing so), or pick the **Anthropic managed** card, or **Legacy ZDR** (Zero Data Retention) where it appears. The second setting, **Safety Case and Transcript storage**, needs changing whenever it still names the old bucket. Both are on each workspace's Data retention page in the Claude Console, for customer-owned storage in the Enterprise Frontier Safeguards (EFS) beta.